A travel startup is writing the first call of an itinerary assistant. Planning chats run long, and the developer wants Claude's API to hold on to the conversation from the opening message so that follow-ups can be brief.

That opening call is the create request of a message thread, a beta feature of the Claude Messages API. It is the request he would send anyway to `POST /v1/messages`, with the full `messages`, the `system` prompt and the `tools`, plus one extra field:

```json
"thread": {"type": "create"}
```

The beta header `message-threads-2026-08-12` goes with it. The API stores the conversation, including Claude's reply, under the response `id`. He saves that `id`, because the next request names it as `previous_message_id`. He also records the traveler's message and Claude's reply in his own storage, as the response doesn't say whether the API stored the turn.